A market research firm summarizes open-ended survey answers and packs them into requests using a home-made size guess tuned on Claude Opus 4.6. Clients are quoted a price from the same guess. The firm now plans to run next quarter's surveys on Claude Opus 5.6.

The guess needs revisiting because of the tokenizer, which splits text into the tokens that the model counts. When moving from Claude Opus 4.6, 4.5 or 4.1 to Claude Opus 5.6, the same text can take up to about 35 percent more tokens. Answers that measured 10,000 tokens could reach about 13,500.

Add headroom in three places:

* `max_tokens` (`maxTokens` in Java and PHP, `MaxTokens` in C# and Go)
* compaction triggers, if the app uses compaction (beta)
* cost estimates

Then check the client-side guess against token counting, using real survey answers.